A fitness studio owner is planning three kinds of online sessions: private coaching, small classes and large open workouts. Before writing the description of each plan, she asks her developer how sharp the picture can get in each one.

For an app built on the Zoom Video SDK for Web, the answer depends on session size. The reference in the partner-built Zoom plugin (anthropics/knowledge-work-plugins) lists three resolution tiers. One-to-one calls go up to 1080p. Small groups go up to 720p. Larger sessions are adaptive, with no fixed figure listed.

Her private coaching falls in the 1:1 tier, so it can reach 1080p, while a small-group class tops out at 720p. The first two figures are upper limits, written as "up to". The developer can read a device's maximum quality with `stream.getVideoMaxQuality()` after joining.